An online furniture store rewrites thousands of product descriptions overnight as one bulk job. A startup script asks which models exist, and a finance dashboard pulls spending figures each morning. The developer wants to point all three at Claude in Amazon Bedrock.

The `bedrock-mantle` endpoint serves the Messages API at `/anthropic/v1/messages`, but five API endpoints are not available on it: Message Batches, Models, Admin, Compliance, and Usage and Cost.

Each part of the store's setup is affected. The overnight job cannot be submitted through Message Batches on `bedrock-mantle`, though the Messages API itself works there. The startup script cannot query the Models endpoint, so it needs a known model ID such as `anthropic.claude-sonnet-5`. The dashboard cannot read from Usage and Cost. Scripts written for the Admin or Compliance endpoints have nothing to call on `bedrock-mantle` either.